# Design note: growing a Claude Agent SDK agent from an empty configuration

**Context.** The guided demo in Anthropic's agent-sdk-workshop repository assembles its configuration in `build_options()`, a function in `agent.py`. This note describes the starting point and the first extension, using the Python Claude Agent SDK.

**Starting point.** When all toggles are off, the function returns a minimal options object:

```python
ClaudeAgentOptions(
    model="claude-sonnet-4-6",
    system_prompt=BASE_SYSTEM_PROMPT,
    mcp_servers={},
    allowed_tools=[],
    agents=None,
    hooks=None,
    permission_mode="bypassPermissions",
)
```

There are no tool servers, allowed tools, sub-agents or hooks here. Because nothing can be called, no agentic loop (the repeated cycle of tool call and result) takes place, and the model answers a single time. Connection lifecycle, streaming and message parsing are handled by the SDK even in this bare form.

**First extension: custom tools.** Adding tools changes two of these fields.

- `mcp_servers` maps a server name to a bundle of tools. The bundle is the server object that `create_sdk_mcp_server()` builds from functions decorated with `@tool`.
- `allowed_tools` lists the names of the tools.

```python
mcp_servers={"research": research_server},
allowed_tools=["mcp__research__search_company_news"],
```

In this snippet `research_server` is the object produced by `create_sdk_mcp_server()`, and `"research"` is the name under which it is registered.

**Execution model.** The word "server" can suggest a separate program, but that is not how these tools run. The SDK executes bundled `@tool` functions locally, in the same process as the application, without launching a subprocess.